Pulling up the recent issues of one particular Sentry project inside Claude Code takes a single command followed by the project's name. The command belongs to the Sentry plugin, listed in the Claude plugin marketplace on claude.com, and it is called `/getIssues`. Its form, with a placeholder standing for the project, is:

```
/getIssues [projectName]
```